Kwame runs a weather-data server on the Model Context Protocol (MCP) and has been adding his own `done: true` flag so that clients know a reply is final. He wonders whether the protocol has a standard way to say this.

It does in MCP 2026-07-28. Each result carries a `resultType` field, and the `ResultType` type describes its values:

```ts
type ResultType = "complete" | "input_required" | string;
```

The value `"complete"` means that the request completed successfully and the result contains the final content. Kwame can drop his flag and send this alongside the result's other fields:

```json
{ "jsonrpc": "2.0", "id": 1, "result": { "resultType": "complete" } }
```

The other named value, `"input_required"`, signals that the request needs additional input. The type also ends in `string`, so the two named values are not the only strings it admits.